**Ending a cloud turn stuck on an MCP request**

Claude's task in a Claude Code cloud session can sit waiting for something a Model Context Protocol (MCP) server asked for, while neither claude.ai/code nor the **Code** tab of the Desktop app displays a card for it. Without the card, those surfaces give the user no way to supply the answer. What remains available is the stop button, which ends the turn in the user's own session. The pending request in this situation is an elicitation request.